An appliance maker's repair chatbot sends a long service manual with each Claude API request to Claude Opus 4.6 and relies on the prompt cache to reuse it. Right after a deploy that changed only how Claude reasons, the developer saw the first request fail to reuse the cached manual, although not a word of the manual had been edited.

This miss is expected. The deploy moved the bot from extended thinking (a fixed `budget_tokens`) to adaptive thinking (depth set by `output_config.effort`). In Python SDK terms, the first line below became the second and third:

```python
thinking={"type": "enabled", "budget_tokens": 10000},

thinking={"type": "adaptive"},
output_config={"effort": "high"},
```

Thinking settings are part of the cached prompt, so the first request after the switch misses the prompt cache. A rollback on Claude Opus 4.6 or Claude Sonnet 4.6 has the same effect: after the budget is restored, the next request misses the cache.